A Python bot posts daily trail-condition notes for a ski resort. It treats the opening item in Claude's reply as the note. That worked for simple updates and failed on a day when Claude had to weigh several weather reports.

The cause is thinking, the reasoning Claude does before it answers. In the Messages API, thinking blocks come ahead of the answer in `response.content`, so the first block isn't always the text. Because Claude thinks little or not at all on simple requests under adaptive thinking, position is an unreliable guide. Reading by block type works in either case:

```python
for block in response.content:
    if block.type == "text":
        print(block.text)
```

The loop skips any block whose type is `"thinking"` and prints only the answer, wherever it falls in the list.